**Q: We locked egress down on IPv4 and use `egress.mode: closed`, so I figure our sandboxes are sealed. Anything to verify before upgrading self-hosted Claude Managed Agents from 0.16.0 on Kubernetes?**

IPv4 alone doesn't settle it. After an upgrade from 0.16.0 or earlier with `egress.mode` set to `closed` or `gateway`, sandboxes don't start if they can reach either of these:

* the internet over IPv6
* node-level DNS, such as NodeLocal DNSCache

Rules written only for IPv4 don't tell you whether those routes are shut. Run the startup checks yourself as part of your upgrade preparation, and close any open route that they reveal. That way you find the problem before sandboxes refuse to start on the new release.